**I've built plenty of agent loops. What does the request look like in orchestration mode, and does `system` differ when it's off?**

The `system` value is identical either way. The Claude API's Python orchestration-mode example, a session switch for default fan-out to parallel subagents, makes this call in its main loop:

```python
with client.messages.stream(
    model=self.model,
    max_tokens=64000,
    system=SYSTEM_PROMPT,
    output_config={"effort": EFFORT},
    tools=[WORKFLOW_TOOL, BASH_TOOL],
    messages=self.messages,
    timeout=REQUEST_TIMEOUT_SECONDS,
) as stream:
    response = stream.get_final_message()
```

The example sets the model to `claude-opus-5-6`, `EFFORT` to `xhigh` and the timeout to 600 seconds. `WORKFLOW_TOOL` is the fan-out tool, and `BASH_TOOL` runs shell commands. `SYSTEM_PROMPT` stays static all session; mid-conversation system messages in `messages`, on models and platforms that support them, announce mode changes.